`network.deniedDomainReasons` is an optional map in Anthropic Sandbox Runtime (srt). Each key is an entry from `deniedDomains`, matched by exact string, and each value is a model-facing reason. When that entry denies a connection, the reason appears in the `<sandbox_violations>` line, while entries that have no reason report a generic one. A good reason states what is blocked and names the sanctioned alternative.

```json
{"github.com:22": "SSH pushes to GitHub are blocked; use an https:// remote"}
```